**Questions and answers on MCP and artifacts in Claude Code 2.1.281**

*Why are MCP Apps UI resources missing from resource lists?*
Claude Code 2.1.281 changed MCP resource lists to skip them. The change covers both the resource list tool and @-mention suggestions. Such a resource can still be read by its URI.

*What keys work in the `/mcp` server list?*
The release gave `/mcp` and `/workflows` paging with PgUp/PgDn and Home/End, along with j/k and mouse input like other lists. Their arrows follow rebinds of `select:previous` and `select:next`. In `/workflows`, `x` stops whichever run the pointer is on.

*Can an MCP entry stop the Claude apps gateway from starting?*
Yes. As of 2.1.281 the gateway refuses to start if a `managedMcpServers` entry has an `envHelper` path with either of these prefixes:

```text
\??\
/??/
```

The reason given is that current Claude Desktop refuses to run that path form.

*May an artifact page use scripts from unpkg.com?*
It may. The Artifact tool, which Claude uses for artifact pages, was changed in 2.1.281 to let Claude load scripts from unpkg.com in those pages.

*Where did the artifact links under the prompt go?*
They were merged into a single footer pill, displayed as `⧉ name` or `⧉ N`. The pill opens `/artifacts`, which lists the current session's artifacts first.